Claude Fable 5.2 runs at `high` effort on the Messages API unless a request sets another level. Its list prices per million tokens are $8 USD for input and $40 USD for output. Prompt caching adds three rates: $10 for a write to the 5-minute cache, $16 for a write to the 1-hour cache and $0.20 for a read. The cache read rate is this model's own, since that price differs from model to model.